A freelance translator closed the window of the break timer Claude had built for her, yet its small icon stayed at the top of her Mac's screen. She assumed something had gone wrong.

This is expected for artifacts installed as apps through Claude Desktop, a beta feature. An installed app that has a menu bar item on macOS, or a system tray icon on Windows, keeps running after its window is closed.

To stop the app on macOS, she quits it from the Dock, or presses Cmd+Q while it is the active app. A Windows user stops it by opening the tray icon's menu and selecting "Exit." The menu bar item or tray icon is one of the features an app has to ask permission for, and it shows while the app is open.